**Existing members of `ActionContext`**

`ActionContext` is the TypeScript interface of the context object given to action handlers in the claude-agent-sdk-demos email agent. The UI state and components design adds `uiState` to it and treats the members below as already existing. The list is partial, since the interface has further members.

```typescript
emailAPI: EmailAPI;
callAgent: (options: AgentOptions) => Promise<StructuredOutput>;
notify: (message: string) => void;
log: (message: string, data?: Record<string, unknown>) => void;
sendEmail: (params: SendEmailParams) => Promise<void>;
addUserMessage: (content: string) => void;
addAssistantMessage: (content: string) => void;
```